**Q: I'm new to Claude Tag admin. Where do I go to pick an MCP server, and why do some entries in the list say "Custom"?**

Open **Organization settings > Claude Tag**, find **Claude's access**, select the **Claude's connectors** tab, and click **Add**. That opens the list of connectors. A **Custom** badge on a server means your organization has already added that server on claude.ai, so you can select it directly and move on to signing in or entering headers. Keep in mind that adding a server from this tab turns it on in every workspace and channel unless its host is already listed there.